Which setting keeps a birdwatching app's agent on two ornithology sites when it looks up migration dates? The developer has enabled the web tools and is now choosing network settings.

Claude Managed Agents runs tools in a sandbox described by an environment config, and that config has a `networking` choice. Of the options, `limited` is the only one that constrains `web_fetch` and `web_search`; it holds them to the hosts listed in `allowed_hosts`. Choosing `unrestricted` places no such limit on them.

Two consequences matter here. An empty `allowed_hosts` under `limited` means those tools return no page or search result, so both ornithology sites must be listed. And a host added for the web tools is opened to the sandbox too, so code the agent runs there can reach those same sites.